**Q: When `ui/open-link` comes back successful for an allowlisted URL, I mark the step "visited" in my MCP App. That's safe, isn't it?**

That response doesn't prove a visit. When Claude bypasses the **Open external link** confirmation modal, which happens for a Connectors Directory connector whose destination is in **Allowed link URIs** and whose request follows a real user gesture, the `ui/open-link` request resolves successfully once the open is attempted. The result carries no indication of whether the browser actually opened the tab. Your MCP App therefore shouldn't treat success as confirmation that the user reached the destination, and a "visited" marker based on it alone can be wrong.